**`execute_sql` and `readonly` in DBHub (Claude Agent SDK)**

`execute_sql` is the tool through which DBHub, an MCP server for database access, runs SQL for a Claude Agent SDK agent. Left unrestricted, it executes any statement the agent emits, and that includes writes. Adding `readonly = true` to the DBHub configuration file makes DBHub reject `INSERT`, `UPDATE`, `DELETE` and DDL statements, so even an agent that emits a write cannot change the data.

```toml
[[tools]]
name = "execute_sql"
source = "production"
readonly = true
```

Here `production` is the `id` of a `[[sources]]` entry in the same file.